A hardware company's patent counsel wants to line up each part of a patent claim against a rival's device. Down the hall, a colleague needs to see whether the evidence supports every required piece of a breach-of-contract case.

One skill serves both of them: `claim-chart`, in the Litigation Counsel Plugin (`litigation-legal`) from Anthropic's claude-for-legal repository. It produces either a patent claim chart, for infringement, invalidity or review, or a civil element chart for any cause of action or defense.

```
/litigation-legal:claim-chart
```

In both forms the chart maps element by element, every cell is pin-cited, and gap detection is part of the work. The skill ships with a cause-of-action template library. The command can build a new chart or review an existing one, and the result is a draft that an attorney must verify.